# Line-by-line: one deployment file and the three files it depends on

A deployment file for `ant apply` (in the `ant` CLI, version 1.30.0 or later) can contain no Claude API resource IDs at all. Here is `deployments/nightly.md`:

```markdown
---
name: Nightly review
agent: ../agents/reviewer.md
environment_id: ../environments/cloud.yaml
resources:
  - path: ../memory_stores/review-notes.yaml
    access: read_write
schedule:
  type: cron
  expression: "0 3 * * *"
  timezone: America/Los_Angeles
---

Review any open pull requests. Start with the oldest.
```

| What is written | What it does |
|---|---|
| `agent: ../agents/reviewer.md` | Reaches the API as `{type: agent, id, version}` |
| `environment_id: ../environments/cloud.yaml` | Reaches the API as the environment's ID |
| The `resources` entry | Attaches the memory store with `read_write` access |
| The `schedule` block | Sets a nightly cron run in the Los Angeles time zone |
| The closing prose | Becomes the message that starts each session |

A relative path can stand in wherever the API expects another resource's ID. `ant apply` figures out which resources must exist first, creates them in that order and puts the real IDs in place.

The three targets are short. `environments/cloud.yaml` has a `name`, a `description` and `config: {type: cloud, networking: {type: limited, allow_package_managers: true}}`, which describes a cloud container with limited networking. `memory_stores/review-notes.yaml` gets by with only `name` and `description`.

`agents/reviewer.md` adds one more link to the chain. It attaches a local skill with `skills: [../skills/pr-summary]`. Its `tools` list contains the toolset `type: agent_toolset_20260401`, with the `configs` entries `{name: web_search, enabled: false}` and `{name: web_fetch, enabled: false}` turning off those two tools.